**The URL policy is your code and your responsibility**

The URL policy in Claude's beta browser toolset (Python and TypeScript SDKs) is written by you, and making it production ready falls to you too. It must cope with hostnames and URLs taken from page content, which an attacker can choose. Only your driver sees clicked links, submitted forms, redirects and a page's own requests, so check those there with the policy's `is_allowed` test. This Playwright hook misses WebSocket handshakes, service-worker requests and redirect hops, which need separate handling.

```python
# Registered with context.route("**/*", self._guard)
def _guard(self, route):
    if not is_allowed(route.request.url):
        return route.abort("blockedbyclient")
    route.continue_()
```